**Give your message parser a default branch**

Imagine a tool that saves the flagged messages of each Safety Case and raises an error on any type outside a fixed list. It would break on a read as soon as Anthropic returned a new type, and flagged messages expire. Let unknown values pass through. In the beta Safety Cases API, the message read fields where Anthropic can introduce new types are `content_unavailable_reason`, `actor`, and `read_reason` (one known type is `safeguards_review`).